The API version is something that every Claude API request uses, including requests made from Rust. In this version of the Anthropic Rust SDK (the `anthropic` crate, in beta), the API version sent is `2026-10-21`. So when your program calls `client.messages().create(params)`, that request goes out with API version `2026-10-21`.